**Decision guide: does Markifact's GA4 Audit plugin match the job?**

Someone weighing GA4 Audit by Markifact can compare their needs with what its listing in the Claude plugin marketplace states. Four questions cover the comparison.

**Is the thing to be reviewed a Google Analytics 4 property?** That is the plugin's subject. It audits Google Analytics 4, shortened to GA4, and the audit is run in Claude.

**Does the concern fall within a named area?** The plugin's 58 checks reach across ten areas. A question about traffic quality, events, key events or ecommerce falls within the list. So does a question about settings, retention, attribution or data streams. Integrations and personal data in URLs complete the set. If the concern is one of these ten, the listing says that the checks extend to it.

**Are fixes wanted as well as findings?** The plugin goes further than checking. According to its listing, it also fixes what it can in the property. The wording is qualified, so a reader should take it as covering the problems that the plugin is able to fix and should not assume that every finding will be repaired.

**Who decides whether a fix goes ahead?** The user does. The listing's words are "fixes what it can after your approval", which means that approval comes first and the fix follows.

A team that runs a GA4 property, has questions in the ten listed areas and wants to approve fixes before they are made fits the case that the listing for Markifact's plugin describes.